Oluwaseun's company already has its data warehouse connected to Claude in Slack. Now the analytics team has a second service account with broader permissions, and he wants only their channel to use it.

Since the connector is already on Claude Tag's **Claude's connectors** tab, he can add a further credential to it. On the connector's page, he selects **Add credential** from the **⋮** menu at the top of the page. The new credential is off everywhere until he picks it in a channel's row under **Assign access**. If the analytics channel isn't listed there, he selects **Add place** to add it, then picks the credential in its row.

This differs from the first credential added for a service on that tab, which applies in all of Slack once saved. To keep the new credential confined, the analytics channel should be private.